**Combining reference and query objects in the scvi-tools label transfer reference**

The label transfer reference of the scvi-tools skill (bio-research plugin, Anthropic's knowledge-work-plugins repository) shows how to combine annotated reference cells and labeled query cells for joint visualization after scANVI label transfer. Each AnnData object gets a `dataset` column marking its origin. Each scANVI model's latent representation is stored under `obsm["X_scANVI"]`, and scanpy's `sc.concat` joins the two objects.

```python
adata_ref.obs["dataset"] = "reference"
adata_query.obs["dataset"] = "query"

adata_ref.obsm["X_scANVI"] = scanvi_ref.get_latent_representation()
adata_query.obsm["X_scANVI"] = scanvi_query.get_latent_representation()

adata_combined = sc.concat([adata_ref, adata_query])
```